**Comparison: `tools.custom` and `tools.mcp_toolset` in Anthropic's Terraform provider**

The `anthropic_beta_agent` data source in the Anthropic Terraform provider (`anthropics/anthropic`, public beta) reads a Claude Managed Agents agent, including its `tools` list. Two of the shapes found under that list are `tools.custom`, which describes a custom tool, and `tools.mcp_toolset`, which describes tools from an MCP server. Every attribute in both shapes is read-only.

| | `tools.custom` | `tools.mcp_toolset` |
|---|---|---|
| Number of attributes | Four | Three |
| Naming attribute | `name` (String) | `mcp_server_name` (String) |
| Other Strings | `description`, `input_schema` | None |
| Nested attributes | `permission_policy` | `default_config` |
| Attributes list | None | `configs` |

A custom entry is mostly flat. Three of its four attributes are Strings, and `permission_policy` is the only one that opens into a nested structure.

An MCP toolset entry has the opposite balance. Its only String is `mcp_server_name`, while `default_config` is a nested attributes object and `configs` is an attributes list.

The two shapes also differ in where the permission policy sits. On a custom tool it is a direct attribute of the entry. An MCP toolset has no top-level `permission_policy`, and one place to find it is a level down, inside `default_config`. That object is the resolved default configuration for all tools from an MCP server, and it contains two read-only attributes: `enabled`, a Boolean, and `permission_policy`, the permission policy for tool execution. The schema for a custom entry lists no `enabled` attribute.